The Rill plugin in the Claude marketplace, according to its listing, gives an agent deep knowledge of the resource types used in the Rill business intelligence platform. Six types are named: models, metrics views, canvas dashboards, explore dashboards, connectors and themes. With that knowledge, the listing says, the agent can build and iterate on Rill projects from scratch or modify projects that already exist.